**A one-hour watch ends after thirty minutes**

Rafael's agent follows a nightly import job that runs for most of an hour. The call asked to watch for 3600000 milliseconds and was accepted, but events stopped arriving at the half-hour mark.

The built-in `Monitor` tool in the TypeScript Agent SDK, which delivers events from a background script or WebSocket to Claude, uses `timeout_ms` as the watch's deadline in milliseconds. It defaults to 300000 and accepts values up to 3600000. The effective deadline, however, is at most 1800000, which is 30 minutes, so a larger accepted value is shortened to that.

At the deadline the watch ends and Claude receives one notice, so it can start a new watch if it still needs one. Rafael plans for consecutive watches of at most 30 minutes each and tells his agent to start another one while the import is still running.